**Q: Our MCP servers are clearly working in Claude for M365, yet the connection counts in the traces read 0. Is the telemetry broken?**

On a third-party platform connection, 0 is expected. The MCP connection counts sit on `agent.query`, the root OpenTelemetry span of each user turn. The add-in takes them, along with the three `mcp.fetch_*` attributes, when it finishes loading the connectors of the user's Claude account. The counts cover every MCP server connected or failed at that moment, including servers from your deployment's configuration.

A third-party platform connection, including one managed from the Enterprise Admin Console, loads no Claude account connectors. The counts therefore read 0 even while MCP servers from your deployment's configuration are connected.